**Wrappers that filter environment variables**

A wrapper script that hands Claude Code only a chosen set of environment variables won't forward new ones unless they are listed. When readying self-hosted runners for server-side auto mode checks, extend that set with whichever proxy, certificate, Amazon Bedrock, or Google Cloud variables you moved from repository settings onto the runner. The list also needs `CLAUDE_CODE_AUTO_MODE_SERVER`. This holds for self-hosted environments, a public beta available to Team and Enterprise plans.